**Where a shared Claude Code mod should place its cacheable text**

The author of a Claude Code mod that other people run has no say over which provider their requests pass through. That matters for prompt caching in `$.model.complete`, because `system` and `prompt` are interchangeable for cached static content only when requests are known to reach the Claude API directly, using an API key or a Claude subscription. Without that knowledge, and in any mod that other people run, the unchanging text that every call repeats belongs at the beginning of `prompt`.